**Mods and MCP tool policies (TypeScript Agent SDK)**

A mod, which comes from a plugin the application loads, can make its own call to a tool on an in-process MCP server. That call can run without the application's approval whether the tool's `permission_policy` is `always_ask` or `always_deny`. Both values govern the calls Claude makes: the first requires approval and the second blocks them. These policies live in the `McpServerToolPolicy` list, which requires Agent SDK v0.3.301 or later and Claude Code v2.1.301 or later.